**Letting a subagent use skills it didn't preload**

A Claude Code custom subagent preloads the skills named in its `skills` field, but it may also need others during a task. Reaching those unlisted skills depends on the subagent's tools. If the agent file defines a `tools` list, for example `tools: Bash, Glob, Grep, Read, WebFetch, WebSearch, Skill`, the entry that preserves this ability is `Skill`, so keep it there.